A program coordinator at a nonprofit spends her week on Slack chores: writing status roundups, nudging a director for sign-off, typing up what long discussions decided, and skimming channels she never has time to read.

Claude Tag, which puts Claude in Slack on Team and Enterprise plans, has three common uses that match.

- **Tracking projects and chasing approvals**: Claude produces standing status digests and runs follow-ups until an approval lands.
- **Turning threads into docs and tickets**: once a discussion is settled, it becomes the decision doc, the customer reply, or the filed tickets.
- **Working from her own channel**: she asks scratch questions, gets digests of channels she doesn't follow, and gets follow-ups on what she said she'd do.

She starts any of them by mentioning `@Claude` in a channel that Claude is in.